**Making a tool input optional for Claude**

To let Claude skip an input when calling a tool written with the MCP Python SDK, give that function parameter a default value:

```python
async def find_available_rooms(
    day: date, hour: int, people: int = 1
) -> dict[str, Any]:
    """Find rooms that are available for one hour and seat enough people."""
```

Here `people` is described to Claude as `{"type": "integer", "default": 1}`, and it falls back to 1 when left out. `day` and `hour` carry no default, so every call has to include them. The generated input schema lists those two under `required`.